"Don't let infrastructure slow down your agent build," an Anthropic article by Alexander Bricken dated December 14, 2026, says that building a test set for agent evals often means discovering the process a business already uses to record its inputs and outputs. Each closed case holds an input and a human decision. A frozen copy of that data captures both, so ground truth exists before the agent does, and the test set can expand from a few handwritten cases to a representative sample without a redesign. Lacking such a copy, the operations team has to recreate the ground truth by hand.